**Marking a user's account as suspended**

A platform that has suspended the account of an entity it serves can state this on the entity's Claude API user profile. The value `"suspended"` goes in `account_status` under `external_user_details`, and nothing else needs to be sent because other fields keep their values. The call is made to the beta Update User Profile endpoint. `external_user_details` is not accepted under the legacy beta headers `user-profiles-2026-03-24` and `user-profiles-2026-08-18`.

```bash
curl https://api.anthropic.com/v1/user_profiles/$USER_PROFILE_ID \
    -H 'Content-Type: application/json' \
    -H 'anthropic-version: 2026-10-21' \
    -H "Authorization: Bearer $ANTHROPIC_API_KEY" \
    -d '{"external_user_details": {"account_status": "suspended"}}'
```